A platform engineer inherits an inventory script from a predecessor. It reads one organization-level flag about whether data is retained and copies that answer onto every workspace row. He wants to know whether the copying is sound.

The flag is `api_zero_data_retention_enabled`, from the Compliance API endpoint `GET /v1/compliance/organizations/{organization_id}/settings`, which returns an organization's effective (enforced) settings. It is reported for Claude Console organizations and tells whether Anthropic has turned on zero data retention for that organization.

Copying it to each workspace is not safe. The value might not apply to workspaces that have their own retention setting, and the endpoint does not reflect such workspace-level settings. The script should record the flag once, against the Claude Console organization, and stop presenting it as the state of every workspace.